A passphrase-protected key doesn't meet the requirements for a server certificate that you issue for a Claude Enterprise MCP tunnel, and neither does a 1,024-bit RSA key. The accepted choices are RSA with at least 2,048 bits, or ECDSA using named curve P-256, P-384, or P-521. Whichever you pick for the server key, leave the passphrase off.